A furniture maker has a set of pages showing his finished tables and chairs, all saved in one folder in Folder. He wants customers to see them on the web before a craft fair. He has no web address of his own yet, though he may buy one.

The `folder-websites` skill in the Folder plugin, listed in the Claude Marketplace, covers putting a folder from Folder online as a website. The site can use one of two kinds of address: a free name on folder.dev, or a domain the person owns. The skill also covers taking the site down.

It is meant for when a person asks to put a site, a portfolio or a folder of pages online. Without a domain, he would ask Claude to publish the folder at a free name on folder.dev, and he could ask to take it down after the fair.